Money is tight for Inès, a second-year law student, and she counts on her supermarket loyalty perks. Before she tries buying groceries through an AI assistant, she wants to know whether those perks still apply.

The French listing for the Carrefour plugin, in the Claude marketplace, says that they do. Its wording is "Budget maîtrisé : profitez de vos avantages Club et cagnottez à toutes les courses." The sentence makes two claims. Users benefit from their Club advantages, and they build up loyalty credit, which is the meaning of "cagnottez", on every shop. The listing puts both under the label "Budget maîtrisé", or "budget under control", so it presents them as a way to keep spending in hand. Going by that listing, Inès would keep her Club advantages and add to her loyalty credit each time she shops with the plugin.